**Test connection uses the form, not the saved configuration**

**Test connection**, in the endpoint dialog box for Claude Enterprise Inference hooks, sends a synthetic test prompt using whatever URL and headers are in the form at that moment. Saved values are ignored, so stored header values have to be typed in again first. A successful result states whether the AI security server answered allow or deny, which exposes a deny-everything default ahead of enforcement. It also gives the round-trip time Anthropic measured for that single request on a new connection, handshake included.